**Claude Sonnet 5.5 thinking blocks and linked accounts**

A Claude Sonnet 5.5 `thinking` block is usable by the account that produced it and by accounts linked to that one. If any other account includes the block in a request, it is dropped before reaching the model, and the request succeeds without that reasoning. The restriction does not extend to blocks from earlier models: a history mixing Claude Sonnet 5 and Claude Sonnet 5.5 turns, sent from an unlinked account, loses only the Claude Sonnet 5.5 blocks to this rule.